Priya maintains a tutoring site and has just moved her embedded Zoom lessons from a full-page layout into a box beside the worksheet. She copied her join call over and wonders whether every field name carries across unchanged.

One does not. The zoom-meeting-sdk-web skill, part of the partner-built Zoom plugin for Claude in the anthropics/knowledge-work-plugins repository, warns that the Zoom Meeting SDK for Web spells the password field differently in its two integration options. Client View, the full-page option, uses `passWord` with a capital W. Component View, the embeddable option, uses lowercase `password`. The skill lists the wrong spelling among Component View's common failure points.

Priya's new call should read:

```ts
await client.join({
  signature,
  sdkKey,
  meetingNumber,
  userName,
  password,
});
```

Her old Client View call to `ZoomMtg.join` passed `passWord` instead.